**The `too-many-tunnels` error in srt**

A `503` carrying `X-Proxy-Error: too-many-tunnels` means Anthropic Sandbox Runtime (srt) has reached its limit of simultaneously TLS-terminated tunnels, 256 by default. Open keep-alive tunnels occupy slots even when idle, while `excludeDomains` hosts use none. Because a slot is taken before the client's first bytes are seen, even SSH or another non-TLS CONNECT to a host that would be terminated is turned away at the limit. srt logs the refusal as a violation once per command until half the slots free up. The limit, any integer from 1 to 65536, is `network.tlsTerminate.maxTunnels`.